**Grant lifetime versus access token lifetime in Claude Managed Agents**

Grant lifetime and access token lifetime are separate values in the Claude Managed Agents workload authorization flow (beta). The grant, a JWT that Anthropic signs to identify an agent and its organization, expires at most 45 seconds after it's issued, and Anthropic records its expiry time in the `exp` claim. The access token that the authorization server returns in exchange has its own lifetime, which that server reports in the response field `expires_in`. Anthropic's example response uses 300 there.